Templates for Smart Reports (aggregate analyses of an organization's Claude usage) are numbered by save: the count begins at 1 with the first save and rises by one each time afterward. When an organization admin saves an edit, the Compliance API feed at `GET /v1/compliance/activities` reports the resulting number in the required `version` field, beside `template_id`, on an activity of type `claude_insights_report_template_updated`. A template's second save looks like this in part:

```json
{
  "type": "claude_insights_report_template_updated",
  "template_id": "itpl_01HX...",
  "version": 2
}
```